**When `/fast` wrongly says your organization disabled fast mode**

An organization can have fast mode switched on and still see Claude Code's `/fast` command answer `Fast mode has been disabled by your organization`. This happens when the session's only credential is a bearer token in `ANTHROPIC_AUTH_TOKEN`, for example behind an LLM gateway. To ask whether fast mode is available, Claude Code requires an API key or a claude.ai login; lacking both, it skips the request and assumes the feature is off. Setting the environment variable `CLAUDE_CODE_SKIP_FAST_MODE_ORG_CHECK` to `1` resolves it. In PowerShell:

```powershell
$env:CLAUDE_CODE_SKIP_FAST_MODE_ORG_CHECK = "1"
```